Running `git log` after pulling her feature branch, Noor finds a commit she didn't write sitting among her own. She wants a dependable way to tell her work from the automated fixes before she asks for a final review.

The commit came from PR Steward, the agent that addresses review feedback and attempts to fix failing checks and merge conflicts on the GitHub pull requests you open, in repositories where it's on. It pushes its fixes as ordinary commits on the pull request's branch. Both the author and the committer are:

```text
Claude <noreply@anthropic.com>
```

Noor can look for that name in the pull request's commit list. Because these are ordinary commits, she can undo one by reverting it, and the progress comment that PR Steward posts after a push says what changed.